Olga maintains a shared Linux build machine, and a researcher there reports two different failures when one Claude Code session tries to message another of their sessions on that machine. Both start with `Refusing to send:`, which means Claude Code's check of the target session's inbox socket failed and the target received nothing.

The endings point to different causes. With `reply target is a symlink`, a symbolic link sits at the target session's socket path; Claude Code won't deliver through it, since the link could redirect the message to an endpoint the target session never created. With `cannot vet reply target`, Claude Code couldn't inspect the path at all, for example because reading it hit a permission error.

A one-off refusal usually needs no action. If the symlink refusal recurs for one session, Olga runs `/status` in that session, reads the socket path under `Peer address`, and checks what created a link there.